Noor is a site reliability engineer whose whole stack is scraped by Prometheus. She'd like Claude Code metrics in the same place without adding a collector, including sessions on her company's self-hosted environment.

Claude Code has a Prometheus metrics exporter, enabled with two variables set before running `claude`:

```bash
export CLAUDE_CODE_ENABLE_TELEMETRY=1
export OTEL_METRICS_EXPORTER=prometheus
```

Prometheus then scrapes `http://localhost:9464/metrics`.

The self-hosted environment needs one more check. There, the session binds port 9464 only when the runner is at its default capacity of one. At higher capacity, the runner re-exposes session counters and gauges on its own `/metrics` endpoint instead. If Noor has raised a runner's capacity, she points Prometheus at the runner's endpoint and not at port 9464.